The heartbeat snapshot in the Hardware Buddy BLE Protocol carries two counters of output tokens. `tokens` is cumulative since the Claude desktop app started. `tokens_today` counts output tokens since local midnight; it is persisted, so it survives a restart, and it resets at local midnight, which suits it to a daily counter. Within a snapshot the two fields appear like this:

```json
{
  "tokens": 184502,
  "tokens_today": 31200
}
```